A portfolio analyst has settled on a mix of holdings for a surgeon who is considering the firm. She needs to lay it out so that the surgeon sees what goes where and why.

In the investment-proposal skill from anthropics/financial-services (meeting-prep-agent plugin), this belongs in the "Proposed Investment Strategy" section, which runs 2-3 pages. It covers the recommended asset allocation with rationale, how that allocation maps to the prospect's goals and risk tolerance, the investment vehicles (ETFs, mutual funds, individual securities, alternatives), and a tax-aware strategy (asset location, tax-loss harvesting). The allocation goes into this table template:

```
| Asset Class | Allocation | Vehicle | Rationale |
|---|---|---|---|
| | | | |
```

The blank row is there to be filled in, and the Rationale column puts the reason beside each asset class and its vehicle.